AskUserQuestion is the tool that the command-development skill in Anthropic's plugin-dev plugin recommends for Claude Code slash commands whose input does not work well as simple arguments. The skill gives four examples: choosing between several complex options with trade-offs, selecting multiple items from a list, making decisions that require explanation, and gathering preferences or configuration interactively. In these cases it advises using the tool within command execution rather than relying on command arguments.